A customer service lead at a moulding plant finds one sentence in a defect report too blunt. While the sensitive details are being removed anyway, she asks whether the wording could be made gentler.

The root-cause-capa skill in Anthropic's Claude for Manufacturing plugin says no: "Do not soften the finding." Its redaction pass, which prepares an internal 8D problem-solving report for a customer, removes information the customer should not have, such as scrap value or operator names. It does not reword the finding to sound milder. The skill's example sets two sentences side by side:

- "the process was out of control from 08:20"
- "a process variation was observed."

Replacing the first with the second is not allowed, because the second sentence makes a different claim and that claim is not true. The finding stays at its original strength in the customer version.